The three `Reveal` IAM actions of the Safety Cases API on Claude Platform on AWS differ in whether they expose message content. That API serves teams reviewing messages flagged by automated safety monitoring.

```text
RevealAccountComplianceReviewCases    GET /v1/compliance/review/cases
                                      GET /v1/compliance/review/cases/{id}
RevealAccountComplianceReviewNotices  GET /v1/compliance/review/notices
RevealAccountComplianceReviewItem     GET /v1/compliance/review/items/{id}
```

The first two give no authority to read the prompts and responses of flagged messages. That authority comes from `RevealAccountComplianceReviewItem` and from no other Safety Cases action.